A budget estimate for Claude Sonnet 5.6 has to allow for a higher rate per token and for unchanged text counting as about 30 percent more tokens. The Messages API request needs cleanup too, since Claude Sonnet 5.6 rejects thinking budgets, `temperature`, `top_p`, `top_k`, prefilled assistant turns and forced tool use with errors. Thinking happens even when the request omits it, which is the largest single difference. All of these points hold for code migrating from Claude Haiku 4.5, whose model ID is `claude-haiku-4-5`.